**Q: Building on Claude Opus 5.6. Where are working examples of adaptive thinking, and what does it pair with?**

Adaptive thinking in the Claude API is used together with effort levels. Effort is the Claude API parameter whose levels trade cost against quality, so plan the two settings together when you write the request. Anthropic's adaptive thinking page covers the setup and the effort levels, and its usage examples are written for Claude Opus 5.6:

`https://platform.claude.com/docs/en/build-with-claude/adaptive-thinking.md`

Adaptive thinking is documented separately from extended thinking, the feature that has the `budget_tokens` parameter. For Claude Opus 5.6 examples of adaptive thinking, the address above is the one to fetch.